The prefix `slws_` marks the identifier of a Slack workspace in the Anthropic Terraform provider's description of a Bundle attachment. A configuration that needs to find out which workspace a Bundle is attached to reads this value and does not set it, since the field is a read-only String. On the `anthropic_beta_claude_tag_bundle_target` data source, that field is named `slack_workspace_id`.

```hcl
data.anthropic_beta_claude_tag_bundle_target.example.slack_workspace_id
```